A bike rental operator has two small tools for hooking its Amazon S3 bucket up to Claude, one in Java and one in Rust. Both log the error message when a call is refused. The Java log shows the reason, while searching the Rust log for it turns up nothing.

Both tools call the Admin API for customer-owned storage, part of Enterprise Frontier Safeguards (EFS, in beta). When the API refuses such a request, the reason is in `error.details.error_code` of the response body. In Java, as in PHP and Ruby, the SDK call fails with an error whose text contains that entire body, so logging the text is enough.

The Rust SDK differs: its error text leaves the body out. The Rust tool should call `error_code()` on the API error and log that value, for example `organization_not_eligible`.